The cache-read share of a Claude API agent loop is judged by setting `cache_read_input_tokens` against `input_tokens` plus `cache_creation_input_tokens`, all from the response's `usage`. In a healthy loop, reads from the prompt cache account for most input tokens. A small read count next to the other two prompts two checks: whether prompt caching is engaged, and whether the prompt prefix stays identical from one request to the next.